`/clear` starts a new Claude Code session, and doing so resets the session totals shown by `/usage`. The next session's total cost therefore starts at $0. This behavior applies from v2.1.211. Before v2.1.211, the totals kept accumulating across `/clear` for the lifetime of the Claude Code process, so they included usage from before the clear.